**Can someone show a minimal Python call that gets a Claude response with thinking?**

With the Anthropic Python SDK, pass `thinking={"type": "adaptive"}` to the Messages API. Thinking is the reasoning Claude does ahead of its answer, and `adaptive` lets Claude fit the amount to the request. This example uses `claude-opus-5-6`:

```python
import anthropic

client = anthropic.Anthropic()

prompt = "Should a 25% discount or a $15 coupon go first on a $120 jacket?"

response = client.messages.create(
    model="claude-opus-5-6",
    max_tokens=16000,
    thinking={"type": "adaptive"},
    messages=[{"role": "user", "content": prompt}],
)

for block in response.content:
    if block.type == "text":
        print(block.text)
```

The loop selects blocks by type because the answer may not come first. The `max_tokens` value of 16000 covers thinking and answer together.